**Checking five hundred supplier spec sheets**

A developer at a furniture importer wrote a script that calls a model once per supplier spec sheet and then stitches the answers together. Every new kind of check means rewriting the script by hand. She would rather have the agent write that coordinating program itself.

Claude Managed Agents (in beta) offers this as dynamic workflows, the feature that lets an agent write workflows and start runs. Three terms matter here. A *workflow* is a program that an agent writes to run many agents and combine what they return. A *workflow run* is the execution of one workflow. *Dynamic workflows* is the name of the feature as a whole. For the spec sheets, she describes the check, her agent writes a workflow for it, and the execution that she then follows is the workflow run.